**Q: A colleague told me Boston Public Schools is one of the districts helped by Panorama's Claude tools. True? Any others?**

Your colleague is right. Anthropic's case study on Panorama, a K-12 education company that uses Claude in Amazon Bedrock, names Boston Public Schools and Laguna Beach Unified as districts that the implementation has helped transform student support. Those two are given as examples, and the case study does not provide a full list of districts. It does give the overall reach, stating that Panorama's Claude implementation has expanded to 11 states.